An insurance brokerage's quoting tool opens an agent session first and asks for the customer's name several messages later. At that point the backend tries to hand the running agent that customer's saved notes through `sessions.resources.add()`, and the notes never get attached.

The notes live in a Claude Managed Agents memory store (public beta), a set of text files that persists across sessions. Stores attach at session create time only: `sessions.resources.add()` does not accept the `memory_store` type, so an existing session cannot gain one.

The fix is to reorder the flow. Identify the customer first, look up the store's `memstore_...` ID, then list it in `resources[]` when creating the session. In Python:

```python
session = client.beta.sessions.create(
    agent=agent.id,
    environment_id=environment.id,
    resources=[
        {"type": "memory_store", "memory_store_id": store.id},
    ],
)
```